**I assumed subagent tool calls only wait for me when I set `always_ask`. Mine is on `auto` and still asked for permission. Is that a bug?**

That's expected. In a Claude Managed Agents (beta) multiagent session, two situations make a subagent's tool call need your client's permission. The first is the `always_ask` permission policy. The second is the `auto` policy, when the server evaluates the call and reaches no determination. So `auto` doesn't remove the need for a confirmation handler: your client should still be ready to answer. In both cases the permission request is cross-posted to the primary thread, the session-level event stream, and its `session_thread_id` identifies the subagent's thread.